**Q: We're tuning compaction for an agent built on the Claude API. Any reason not to squeeze the summary down as hard as possible?**

There is. Compaction, which swaps a long conversation for a summary, comes down to choosing what that summary must retain versus what it can safely drop. Make it overly aggressive and you can lose subtle but critical context whose importance only becomes apparent later. A detail that looks minor when the summary is written may be what the agent needs several turns on. Summaries hold on to key decisions and facts but may already shed specific numbers or exact phrasing. Since retention depends on your compaction prompt, write it around what the rest of the task requires.